**Giving tools to a Managed Agents agent on Amazon Bedrock with Terraform**

Four optional blocks are available when you declare the tools of a Managed Agents agent on Amazon Bedrock through the Anthropic Terraform provider. Two have names that end in digits, `agent_toolset_20260401` and `memory_toolset_20261030`, and the other two are `custom` and `mcp_toolset`. None of the four is marked as required in the schema. They are the attributes of an entry in the `tools` list of the `anthropic_beta_bedrock_agent` resource, written inside the resource as in this line:

```terraform
tools = [{ agent_toolset_20260401 = {} }]
```